An EFS bucket, the customer-owned storage that Enterprise Frontier Safeguards (in beta) writes Claude safety data to, serves exactly one Anthropic organization. Using a bucket ties it to that organization, so a second organization can't share it. Several organizations may still share an AWS account, but each one needs a bucket of its own with its own KMS key.